Claude Academy's AI Fluency for Creative Work course offers a certificate, and learners earn it by taking a short assessment. That assessment is the next step after "Putting It All Together", the lesson in which learners watch the full analytical flow demonstrated and then assemble, stress-test and sign their personal AI use policy.